**One second or 15 seconds, by version**

Mod code that has 15 seconds to run on a current Claude Code install but only 1 second on an older one is under a version-dependent limit with v2.1.339 as the dividing line. That release and later ones grant the longer time, and everything before it grants the shorter. Among the time limits for Claude Code mods (plugins that hook into events), this pair of values belongs to the execution time of a `.catch` handler.